Up to 8x faster research, product design, and creative brainstorming is one of the headline numbers in an Anthropic customer case study, and a 5x increase in pair-coding productivity is another, which the study credits to AI-assisted collaboration. Both numbers describe Solvely.ai, the North American company whose AI learning platform offers students Claude-powered learning companions.